**Q: I've read that Agent Skills should be concise, so my description is just `Processes data`. Short is better, right?**

Not when it turns vague. `Processes data` is exactly the sort of description to avoid, along with `Helps with documents` and `Does stuff with files`. Claude selects a Skill by the `description` in its `SKILL.md` frontmatter, and these phrases name neither a concrete capability nor a situation that calls for it.

The field allows up to 1,024 characters, so there is room for specifics. Say which data, which operations and which triggers:

```yaml
description: Analyze Excel spreadsheets, create pivot tables, generate charts. Use when analyzing Excel files, spreadsheets, tabular data, or .xlsx files.
```